**`stop_reason` of `tool_use` with Resumable Messages**

A `stop_reason` of `tool_use` is the signal to run client tools on a request that enables Resumable Messages, the Claude API beta (header `resumption-2026-10-08`) that continues paused turns with a token. Run the calls from every response of the turn, apart from skipped calls. The last response might hold no `tool_use` block at all. Then send one `tool_result` for each call that you ran, in a new `user` message. That request keeps `resumption` enabled and leaves the token out:

```json
"resumption": { "type": "enabled" }
```